Computer use, the beta feature that lets Claude operate the screen in Claude Cowork and Claude Code, keeps working while the user steps away. The computer must be on and awake, and the Claude Desktop app must be open. It works well for many tasks but may struggle with complex multi-step workflows, so complex tasks sometimes need a second try. It is available on Pro, Max, and Ultra plans for macOS and Windows.